`read_page`, `find`, `form_input` and `get_page_text` are examples of the page-aware member tools that Claude calls when using the browser use tool on Claude Platform. Claude uses them alongside clicks and typing, which lets it act on element references as well as on pixel coordinates. The browser itself is driven by the developer's application, which controls it and returns screenshots or page state to Claude.